Priya runs IT for an architecture firm whose staff use Claude Desktop on third-party (3P). Project leads keep asking Claude for text outlines and then rebuilding them by hand as client presentations in the firm's colors. They also want rough wireframes for a project portal.

Design and Slides cover both needs. With them, users of Claude Desktop on 3P ask Claude for a slide deck or for a design, such as a wireframe, and then edit the result directly in the artifact. To match the firm's look, Priya can provide a design system: brand and style templates that Claude follows when it creates designs and slides.

Two conditions apply. Devices need Claude Desktop 4.16336.0 or later, and both features are off by default, so nobody has them until an administrator like Priya turns them on.